A sports league's analytics department has a developer writing a gatekeeper service for its Claude Enterprise organization. Her draft assumes that only typed messages will ever need a yes or no, although analysts also upload match spreadsheets on claude.ai.

Inference hooks make real-time allow or deny decisions on two kinds of items: governed requests and covered files. Anthropic calls her service, known as the AI security server, for both.

Governed requests are the inference requests behind a user's conversation or session. The `prompt` event fires once for each, before inference starts, when **Check prompts and tool calls** is on, which is the default. With **Validate tool calls** also on, `tool_call` fires before Claude's tool calls run.

Covered files are uploads that a file check covers. With **Check files** on, `file` fires before the file is stored. File checks are in beta and cover only some uploads on claude.ai.